Claude Enterprise's CMEK (customer-managed encryption keys) feature accepts only one key, such as a Google Cloud KMS key, and that key covers the whole organization. Adding it turns off or changes some features for every user. The step is also irreversible, since the key can't be removed from the organization or replaced. An Owner or Primary Owner who wants to try CMEK first should do the trial in a separate organization.